A solutions consultant has the road trip planner quickstart from Anthropic's claude-quickstarts repository running and is tempted to jump straight to the parts her client cares about. She asks whether the order of the demo matters.

The setup walkthrough says to do the README's four steps in order, and it notes what three of them involve. Step 2 is the vault demo, and it only lands after a real conversation exists, so she should chat with the planner first. Step 3 is the model picker, built on `agent_with_overrides`. Step 4 is the multi-agent review, which has its own requirement: it needs a request for a full itinerary. A one-fact question is not enough for that step, so she should prepare a whole trip to ask for.